**Which person can see which things on a self-hosted agent server's console?**

Several people may share one self-hosted Claude Managed Agents server, and an administrator may be asked what each of them is able to see after signing in to its console. The question can come up when a team starts using risk detection, where Claude reviews agent sessions and reports findings with evidence and a recommended fix. For a description of who sees what, open the console guide, *Use the console on your server*.